**Timeline: Claude for Government from beta to general availability**

**July: public beta.** Claude for Government, Anthropic's platform for public sector agencies, entered public beta and remained there until general availability.

**September 30, 2026: general availability.** Anthropic announced that Claude for Government was generally available to federal and state agencies.

**September 30, 2026: early access for two more products.** In the same announcement, Anthropic said that the Claude Code command-line interface (CLI) and Claude for Microsoft 365 were rolling out in early access. Both come through the same environment as Claude for Government and carry the same administrative controls. The way into the early access for either product is to contact Anthropic's public sector team.

**From general availability on: the move to the desktop application.** Existing customers can move to the desktop application, and an in-app import lets them bring their conversation history with them. Agencies deploy the application through their standard MDM (mobile device management) platforms.

Two points about data apply to agencies using the platform. Conversation history stays local on the device that the agency manages. Usage exports contain metering data only, so an agency can respond to ATO (authorization to operate) and IG (inspector general) requests without moving sensitive material.